How much went to dining last month? Which subscriptions renewed this week? Questions like these, along with how spending is tracking against a budget or how net worth is trending, can be asked in Claude and answered from a person's own financial data. The condition is that the person has first connected the connector for Copilot Money, the personal finance app from which the answers are pulled.